`cache_control` is an optional top-level parameter in the `params` of a request sent to the Claude API's beta `POST /v1/messages/batches` endpoint. It takes a `BetaCacheControlEphemeral` value or null. When it is set, a cache_control marker is applied automatically to the last cacheable block in that request of the Message Batch.